With a midterm in economic history approaching, a mature student knows he is shaky on two topics and doesn't want to spend his evenings on material the course never covered. The exam-prep skill in the Studytote plugin for Claude addresses this situation. According to the Studytote listing, exam-prep builds an exam revision plan and practice questions from the student's own syllabus, lecture notes and weak topics. So both the plan and the questions draw on his course and on the areas where he struggles. The listing says the skill is to be used when a student mentions an upcoming exam, midterm, final or quiz, so telling Claude about his midterm is the kind of mention it is meant for.